A developer of a recipe-planning app lets customers pay for Claude usage from their own Claude organizations. Her back end asks whether a customer is still connected, and it sometimes disconnects one. After a configuration change, both calls come back with `400`.

These calls belong to Linked billing in Claude Platform OAuth (beta). The status check is `GET /v1/user_profiles/{id}`, and it answers `400` for two reasons: `oauth_app_id` isn't in the form of a client ID, or the beta header is missing. The unlink endpoint, `POST /v1/user_profiles/{id}/unlink`, answers `400` when `oauth_app_id` is absent or isn't shaped like a client ID.

A malformed `oauth_app_id` is the one cause that the two calls share, so she inspects that value first. An unlink body with a well-formed client ID looks like this:

```json
{"oauth_app_id": "clid_01ABcDeFgHiJkLmNoPqRsTuV"}
```